**Could someone show a realistic Claude Code config that lets sandboxed commands reach GitHub, npm, and a single API host on one port?**

Put this in a Claude Code `settings.json`:

```json
{
  "sandbox": {
    "network": {
      "allowedDomains": ["github.com", "*.npmjs.org", "api.example.com:443"]
    }
  }
}
```

The `sandbox.network.allowedDomains` key pre-allows outbound traffic from sandboxed commands so that the sandbox doesn't prompt for these hosts. Each of the three entries uses a different form. `github.com` has no port, so it allows that exact host on every port. `*.npmjs.org` is a wildcard that covers every npm subdomain. `api.example.com:443` carries a port suffix, which restricts that API host to port 443 only. Replace the last name with your own API host. If managed settings set `allowManagedDomainsOnly`, only the managed list applies.